**Managed Agents owns the thinking configuration**

Managed Agents handles thinking differently from the Claude Messages API. Thinking, meaning Claude's reasoning ahead of an answer, is always on in Managed Agents, and the product sets the thinking configuration itself. As a result, an agent definition has no `thinking` field to fill in. The `thinking` parameter familiar from Messages API requests, including values such as `{"type": "adaptive"}` or `{"type": "disabled"}`, has no counterpart in the definition of a managed agent.